If a connector still shows as connected in Claude after you got rid of the plugin it arrived with, that is expected behavior. Fully clearing out a plugin that bundles skills and a connector takes two actions: remove the plugin, then disconnect the connector on its own. Plugin removal in Claude's unified Plugins experience, which puts plugins, skills, and connectors on one page, does not handle the disconnection for you.